**`from_*` and `to_*` fields of thread messages on the primary stream**

`agent.thread_message_received` on the primary thread of a Claude Managed Agents (beta) session records a report or question that a subagent sent to the primary thread's agent. It includes `from_session_thread_id`, `from_agent_name` and `content`. `agent.thread_message_sent` on that thread records a task or follow-up message going from the primary thread's agent to a subagent, and includes `to_session_thread_id`, `to_agent_name` and `content`. The primary thread is the session-level stream at `/v1/sessions/{session_id}/events/stream`; these meanings are specific to it, because the names are relative to the stream being read.